**Q: Our config file keeps a separate model-name mapping for each cloud. Can that be collapsed for the latest Claude models?**

Mostly, yes. On the Claude API, the latest models are identified as follows:

- Claude Fable 5.2: `claude-fable-5-2`
- Claude Opus 5.6: `claude-opus-5-6`
- Claude Sonnet 5.6: `claude-sonnet-5-6`
- Claude Haiku 5.5: `claude-haiku-5-5`

Those same strings are the IDs on Claude Models on Google Cloud (both the Google managed and the Anthropic managed offering), on Microsoft Foundry and on Claude Platform on AWS. Note the hyphen in the version number: it is `5-6`, not `5.6`. Keep a separate mapping for Amazon Bedrock, whose IDs take a different form, such as `global.anthropic.claude-opus-5-6`. On Microsoft Foundry, a request sends the deployment name, which defaults to the Claude API model ID.